The admin panel of a garden-design tool should show, for each Claude workspace, every ceiling along with a badge reading "custom" or "company default". In the first version every badge says "custom", and several ceilings are missing.

That follows from the default behavior of the Rate Limits API's workspace endpoint. It returns overrides only, meaning values stored on the workspace itself. Passing `include_inherited=true` adds the values that the workspace inherits from the organization.

On this endpoint each limit value carries a `source` field that says where `value` comes from, and it maps onto the badges:

- `{"type": "workspace"}` marks an override stored on the workspace ("custom").
- `{"type": "organization"}` marks a value inherited from the organization ("company default").

Without `include_inherited=true`, `source.type` is always `workspace`. The panel must authenticate with Admin API credentials, because a key scoped to a single workspace doesn't work for these endpoints.